A brand can be friendly, clear and free of jargon, and can welcome both beginners and experts, without dumbing down its content, becoming overly casual or losing substance. Anthropic's Marketing plugin, in its brand-review skill, calls this voice attribute "Approachable" and uses it to illustrate how an attribute gets documented. The sentence offered there as a violation is "Yo! This is super easy, even a noob can do it lol."